# Worked example: how Claude Code checks a read through a symlink

Suppose a Claude Code session has one allow rule and one deny rule:

```text
allow: Read(./project/**)
deny:  Read(~/.ssh/**)
```

A symlink at `./project/key` points to `~/.ssh/id_rsa`, and Claude asks to read `./project/key`.

**Step 1: identify the paths.** For a request that goes through a symlink, the permission check looks at two paths, the one Claude asked for and the file it resolves to. This holds for symbolic links on macOS, Linux, and Windows, and for directory junctions on Windows. Here the pair is `./project/key` and `~/.ssh/id_rsa`.

**Step 2: test the allow rule.** Both paths have to match. `./project/key` does, but `~/.ssh/id_rsa` lies outside `project`, so the allow rule doesn't apply.

**Step 3: test the deny rule.** A match on either path is enough. The target falls under `~/.ssh/**`, so the read is blocked.

**Variation: the rule itself names a symlinked directory.** On macOS, `/etc` resolves to `/private/etc`. A deny rule `Read(//etc/**)` blocks `/private/etc/hosts` as well, because on macOS and Linux a deny or ask rule written through a symlinked directory with a `//`, `~/`, or `/` pattern also applies where the directory really lives. Before Claude Code v2.1.268, such a rule didn't apply to a path given by its real location.

**Variation: a search instead of a read.** Imagine that `./project/keys` is a link to the directory `~/.ssh` and Claude passes it as the `path` argument to Grep or Glob. Those tools search the directory that the argument resolves to, and Claude Code applies `Read` deny rules to that directory, so `Read(~/.ssh/**)` covers this search.